**A stopwatch that starts before the work does**

A wind-farm operator measures how long its agent's turbine-report jobs spend working. The developer starts the stopwatch at the first event for each job, and some durations look inflated.

These jobs are workflow runs in Claude Managed Agents (beta), each the execution of a program that the agent wrote to run many agents. The first event, `workflow_run.created`, says only that the agent started a run. The work begins at `workflow_run.status_running`, which can arrive a while later, so that is where the stopwatch should start.

The code also can't assume that running comes next. A run can start idle, meaning paused, and then `workflow_run.status_idle` might arrive before any running event. That idle event never says why the run is paused. The session's budget is one possible cause, but the report should record the pause without naming a reason taken from the event.